# Rate limits and time limits in Claude Code cloud sessions

A cloud session is a Claude Code session that runs on cloud infrastructure, by default infrastructure that Anthropic manages. Cloud sessions are available on Pro, Max, Ultra, and Team plans, and to Enterprise users whose seat includes Claude Code. Two kinds of limit shape what a cloud session can do: usage and time.

**Usage.** Moving work to the cloud does not create a second allowance. A cloud session draws on the same rate limits as everything else the account does with Claude and Claude Code, so a conversation in the Claude app, a local terminal session, and a cloud session all count against one pool. Parallel work multiplies the draw. When several cloud tasks run at once, rate limits are consumed in proportion to the number of tasks.

**Time.** Every cloud session runs in a cloud environment, the saved configuration where network access, environment variables, and setup scripts are defined. A setup script in that environment is cached only if it completes in roughly five minutes, and a slower script does not get cached.

Timeouts also apply to two other things: the commands that Claude runs during the session, and SessionStart hooks. Hooks are scripts that run at session lifecycle events. Both come with default timeouts, and those defaults can be changed.

These two time rules are separate. The adjustable timeouts govern how long a command or a SessionStart hook may run, while the five-minute figure decides whether a setup script is cached.